### Why `MCP_PROTOCOL_NEGOTIATION` can have no effect

Suppose all of your Model Context Protocol (MCP) servers in Claude Code stay on the handshake that predates protocol revision 2026-07-28, even with `MCP_PROTOCOL_NEGOTIATION` set to `auto`, and no tool call turns into an MCP task. Both behaviors belong to compatibility mode, which overrides any value of that negotiation variable. Claude Code v2.1.323 or later runs in compatibility mode when the environment holds `MCP_SDK_GENERATION=v1` at startup. That setting also exposes sign-ins to mix-up attacks and unencrypted credentials, so drop it when it is no longer needed.